**Method and path for creating a user profile action link**

*Claude API, beta user profiles. I want to generate the action link for a profile. GET or POST? Which path?*

Use POST. The endpoint is named Create Action URL, and it sits under the individual user profile in the Claude API's beta user profiles API:

```
POST /v1/user_profiles/{user_profile_id}/action_urls
```

Replace `{user_profile_id}` with the profile's ID, which looks like `uprof_...`. On the direct Claude API, the full address is `https://api.anthropic.com/v1/user_profiles/$USER_PROFILE_ID/action_urls`, with `$USER_PROFILE_ID` standing for that ID. The last path segment is plural and uses an underscore: `action_urls`. A call to this path creates a link that sends the profile's end customer to the Verification Portal.